Claude can still be signed in to a website after you have deleted the stored credentials for it, because taking a login off your list doesn't end a session that is already open. What the action does is permanently erase three things from the list: the site, the username, and the password. This irreversible action is "Remove" in Claude's saved logins, a beta feature that US users on Pro, Max, and Ultra plans are receiving gradually.